**The path `/roles/{roleId}`**

`/roles/{roleId}` identifies a single role in the Zoom Accounts API and supports three operations. `GET` gets role information (`getRoleInformation`), `PATCH` updates role information (`updateRole`), and `DELETE` deletes the role (`deleteRole`).

```http
GET /roles/{roleId}
PATCH /roles/{roleId}
DELETE /roles/{roleId}
```

These three are among the eight operations in the Roles tag, as listed in the Accounts reference file of the Zoom plugin's rest-api skill in Anthropic's knowledge-work-plugins repository.